`bid_ref` identifies a supplier bid record in the claude-for-manufacturing plugin and has this form:

```
<event_ref>/<supplier_id>/<n>
```

Here `event_ref` is the sourcing event, such as `SRC-2026-10-14-PN-4471-B-BO`. `supplier_id` is the vendor record ID, or `unlisted` with the name as the supplier wrote it. The number `n` increments when a supplier restates its bid, and the optional `supersedes` field holds the `bid_ref` that the restatement replaces.